Warehouse supervisor Hana is trying a terminal chatbot that a colleague built in Rust. She has been closing the whole window to get out of it, and she worries that hitting Enter on a blank line sends a wasted question to Claude.

Her colleague used the Rust client from the Model Context Protocol (MCP) tutorial "Build an MCP client". Its `chat_loop` method shows the prompt `Query: ` and accepts questions until she types `quit` or closes standard input. Capitalization does not matter, so `QUIT` works as well. Blank lines are skipped and the prompt returns.

```rust
if stdin.read_line(&mut input).await? == 0 {
    break; // EOF
}

let query = input.trim();
if query.eq_ignore_ascii_case("quit") {
    break;
}
if query.is_empty() {
    continue;
}
```

`read_line` returns 0 at EOF, the end of input. Because the line is trimmed first, one holding only spaces also counts as empty.